**How Chat and Chat + Claude Code seats are billed**

Chat and Chat + Claude Code seats, the legacy seat types on some usage-based Claude Enterprise plans, carry seat fees that are billed annually. Usage is a separate charge, calculated at API rates and kept apart from the seat fees. On sales-assisted plans the usage charge is billed in arrears, meaning after the usage has taken place. These seats are no longer available for new Enterprise contracts.